How long a cached prompt lives can be stated on the cache marker itself when using Claude through the C# SDK. One-hour and five-minute lifetimes are available, spelled `Ttl.Ttl1h` and `Ttl.Ttl5m`. Stating a lifetime is not required. When code does state one, it uses an object initializer on `CacheControlEphemeral` and sets the property named `Ttl`.

```csharp
CacheControlEphemeral oneHour = new() { Ttl = Ttl.Ttl1h };
```